**The 2 MiB ceiling at Claude Code startup**

Memory could grow without bound in Claude Code versions before v2.1.214 if the settings path on the command line led to a multi-gigabyte file or a device file like `/dev/zero`, since nothing checked the size. From v2.1.214, anything over 2 MiB stops `claude` at startup with exit code 1 and the message `Error: Settings file exceeds the 2MiB limit:` followed by the path. To recover, supply a regular JSON settings file smaller than 2 MiB to the `--settings` flag.